Dropping from Claude Ultra to Pro halfway through a project doesn't wipe out the Claude API balance that the Ultra plan already sent to the linked Claude Console organization. The developer can keep spending it up to its expiry. No further monthly credits arrive once the eligible plan has ended. A cancellation or a refund leads to the same outcome, and the rule applies to the API credits included with Max, Ultra, and Team plans alike.